**I haven't touched Claude Security in a while and wanted to export some findings from the old version. Can I still get in?**

No. The earlier version of Claude Security was retired on November 23, 2026. It no longer runs scans, and you can't open it or export findings from it. Most projects were moved automatically to the new experience: their findings were copied into a new project, and the original was archived. Look for that new project first. Some projects weren't moved, including any you had archived yourself. If yours is one of those and you still need its findings, contact your account team or Support by January 12, 2027. Claude Security is in beta on Enterprise plans.